When a competitor makes a move and a marketing team has to judge its impact, Anthropic's Marketing plugin has a skill intended for that moment. The same skill serves teams assembling sales battlecards, as well as teams searching for gaps in positioning and messaging angles that no rival has yet claimed. All three jobs belong to competitive-brief, one of the skills in the knowledge-work-plugins GitHub repository.